**`prefix_binding_mismatch` as the failure condition**

`prefix_binding_mismatch` is the `reason` that an automated prefix check test should treat as a failure. The prefix check verifies that the content before a thinking block hasn't changed, and the Claude API reports results in `input_transformations` under the beta header `thinking-binding-controls-2026-08-01`. In Python:

```python
entries = response.input_transformations or []
assert not [e for e in entries if e.reason == "prefix_binding_mismatch"]
```

A stricter test that demands an empty array also fails after a model switch, where `model_binding_mismatch` or `organization_binding_mismatch` entries are expected.